**How to keep long Claude Haiku 5.5 conversations under 100,000 tokens**

Claude Haiku 5.5 is the lowest-cost of the newest models in Anthropic's cost measurements, below Claude Sonnet 5.5, Claude Opus 5.5 and the frontier model Claude Fable 5.2. It is the first one to try for high-volume work whose outputs you can check. On the Messages API it has a price step: after a prompt passes 100,000 tokens, every token in that request costs 5 times as much, including output. Compaction, which shrinks a long conversation, keeps you below the step.

1. **Count the whole prompt.** Tokens read from or written to the prompt cache count toward the 100,000.
2. **Compact between tasks.** Do it before the prompt reaches the limit.
3. **Or compact at a token threshold.** The `trigger` setting defaults to 150,000, which lies beyond the price step, so change it.
4. **Calculate the trigger.** Find the most your prompt grows from one request to the next, subtract that from 100,000, and go a little lower. If the largest growth is 20,000 tokens, set `trigger` slightly under 80,000. When Anthropic tested 10,000-token turns, a trigger of 90,000 made each request 70% cheaper than the default did.
5. **Check whether you use message threads.** This beta feature stops resending the conversation while a thread lasts, but it supports neither compaction on demand nor most context editing. Threads accept one form of threshold compaction on the Claude API, Claude Platform on AWS and Claude in Microsoft Foundry.